**Q: I have a prompt template for Claude that fills in user-supplied values for a meal plan. What's a clean way to lay out those variables?**

Group the interpolated values, meaning the ones your template inserts, inside a single XML tag whose name describes them. For a meal plan prompt built from a `prompt_inputs` collection, it can look like this:

```
<athlete_information>
- Height: {prompt_inputs["height"]}
- Weight: {prompt_inputs["weight"]}
- Goal: {prompt_inputs["goal"]}
- Dietary restrictions: {prompt_inputs["restrictions"]}
</athlete_information>
```

Each line labels one value, and the surrounding `<athlete_information>` tag holds all four together. This arrangement makes explicit to Claude that the height, weight, goal and dietary restrictions are external input about the athlete rather than a part of your instructions.